A research director at a biotech firm notices that her scientists lose whole afternoons to filings, technical write-ups and supply records, and she asks whether any vendor builds AI agents specifically for her industry. One company that does is Bluenote, a small North American life sciences company profiled in an Anthropic customer case study. Bluenote uses Claude, through the Claude Platform, to build AI agents that run critical operations for life sciences organizations. The range of work is wide: regulatory workflows, technical documentation, manufacturing, and supply chain operations all fall within it. The stated purpose matches the director's complaint, since Bluenote's agents take on this operational load so that researchers can focus on science instead of paperwork.